**We deploy several times a day, which kills our stream connections to long-running agents. What's the lossless way to reattach in Claude Managed Agents?**

A fresh stream alone won't do it, because a stream on a Claude Managed Agents session (beta) delivers only events emitted after it opens and doesn't replay earlier ones. Pair it with the session's event history, in this order:

1. Open a new stream on the existing session.
2. List the full event history and put those event IDs in a set of seen IDs.
3. Tail the live stream, dropping any event whose ID the history already returned.

The history covers what happened while you were away, the stream covers what comes next, and the ID set removes the overlap. Sessions with async tools also need answers to calls in the history that still await yours.